After migrating a service from a static key to Workload Identity Federation, you may find that the Anthropic SDK never federates even though the federation variables are in place. A leftover key or token in the environment takes precedence, and the SDK authenticates with that credential instead. Federation starts once the leftover is unset. The variables to look for are `ANTHROPIC_API_KEY` and `ANTHROPIC_AUTH_TOKEN`.